# RFdiffusion and BindCraft filters compared

Both binder-design papers below set in-silico pass marks, and the thresholds reference of the binder-gauntlet skill (`references/thresholds.md` in anthropics/life-sciences) records both sets. In the table, pLDDT and i_pTM are predictor confidence scores, pAE is predicted aligned error, RMSD is root-mean-square deviation, and AF2 is AlphaFold2.

| Check | RFdiffusion (Watson et al., Nature 2023) | BindCraft (Pacesa et al., Nature 2025) |
|---|---|---|
| pLDDT | monomer > 80 | > 0.8 |
| Interface error | interaction pAE < 10 | normalised i_pAE < 0.35 |
| i_pTM | not in the definition | > 0.5 |
| RMSD | monomer to design < 1 Å | bound-vs-unbound binder < 3.5 Å |

The two RMSD rows measure different things. RFdiffusion compares the monomer with its design model, while BindCraft compares the binder's bound and unbound forms.

BindCraft also has default interface-physics filters, which the reference lists for orientation as reported in the paper's methods:

- shape complementarity > 0.60
- more than 3 interface H-bonds
- fewer than 4 unsatisfied buried polar atoms at the interface
- binder surface hydrophobicity < 35 %

Two warnings attach to the BindCraft column. Its AF2 acceptance marks should be verified against BindCraft's `default_filters.json` before they are quoted, and whether each physics inequality is inclusive should be checked in the same file before the values are quoted as exact.

Neither set is binding. The reference tells Claude to use such numbers as the literature's conventions, not as laws, and to quote the originating paper when applying one. A quantity with no threshold is reported as a value and compared with controls or reference proteins.